A bookkeeper notices that a document-review app, capped at $200 a month, ended up slightly above $200. The amount counted also doesn't match the invoice, and he suspects an error.

Both are expected with linked billing, the beta feature that charges a third-party app's Claude usage to a Claude Console organization. The monthly spend limit for a linked app isn't exact. The request that crosses the limit is still served, and calls already running also finish, so the total can end up a little above the limit.

The mismatch comes from how usage is counted. Usage toward the limit is counted at list price and includes tokens and web searches, and that amount can differ from the amount on the invoice. If the budget has no room for overshoot, he can set a somewhat lower limit on the Linked platforms page.